After rolling out a new AI tool, a product operations lead notices that each product manager is figuring it out alone, and she wants people to learn from one another. HubSpot's experience with Claude Cowork, which lets Claude work with local files and complete tasks autonomously, shows one way that happened. In Anthropic's Q&A with HubSpot leaders, Kolin Koehl, Sr. Director of Product Management and GM of Service Hub, said HubSpot has a Slack channel where PMs share their AI experiments. After the Cowork rollout, PMs filled it with demos of how they set up their "Cowork brain" and what workflows they were executing. Koehl called the learning "contagious" and said Cowork is not just a tool for PMs but "a new way to get product work done."